**How do I lock Claude Code to specific model versions on Bedrock? Some of my team is on Bash, some on PowerShell.**

Set the `ANTHROPIC_DEFAULT_*_MODEL` environment variables to specific Amazon Bedrock model IDs. This is called pinning, and it fixes what each model alias in Claude Code resolves to. In Bash or Zsh, this example pins Opus, Sonnet and Haiku:

```bash
export ANTHROPIC_DEFAULT_OPUS_MODEL='us.anthropic.claude-opus-4-8'
export ANTHROPIC_DEFAULT_SONNET_MODEL='us.anthropic.claude-sonnet-4-6'
export ANTHROPIC_DEFAULT_HAIKU_MODEL='us.anthropic.claude-haiku-4-5-20251001-v1:0'
```

PowerShell users set the same three values:

```powershell
$env:ANTHROPIC_DEFAULT_OPUS_MODEL = "us.anthropic.claude-opus-4-8"
$env:ANTHROPIC_DEFAULT_SONNET_MODEL = "us.anthropic.claude-sonnet-4-6"
$env:ANTHROPIC_DEFAULT_HAIKU_MODEL = "us.anthropic.claude-haiku-4-5-20251001-v1:0"
```

All of these IDs carry the `us.` cross-region inference profile prefix, so adjust them if you use another region prefix or application inference profiles.